Devraj sells industrial pumps and spends many nights on the road. Over the years he has built up a balance of hotel points and reached a high loyalty tier. Before trying any new way of finding rooms, he asks who actually takes the reservation and whether his perks survive.

With DirectBooker, a hotel plugin listed in the Claude marketplace, the reservation is made with the hotel. The listing states that "you book directly with the hotel on their official website." The plugin helps with finding and comparing properties, and the booking step happens on the hotel's own site. DirectBooker says this arrangement gets the traveler the direct rate, meaning the price for booking with the hotel itself. It also says travelers keep what they have earned: points, elite status and benefits, and exclusive member offers. That claim by DirectBooker is the answer to Devraj's worry about his tier.